**Which aspects of design should the written philosophy cover in Anthropic's canvas-design skill?**

Five. In the canvas-design skill from the anthropics/skills repository, Claude writes a design philosophy, a 4-6 paragraph statement of an aesthetic movement, before making any artwork. To capture the visual essence, the skill says to express how the philosophy manifests through:

- Space and form
- Color and material
- Scale and rhythm
- Composition and balance
- Visual hierarchy

Claude then expresses the philosophy visually on a canvas, saved as a .pdf or .png file.